**Q: One of our users says her scheduled task in Claude Desktop on 3P isn't behaving, and I need to file a support request. What should I look at or include?**

Use the diagnostic report. In Claude Desktop on third-party (3P), the diagnostic report has a **Scheduled tasks** section, and that is the part relevant to a support request about tasks that run on a schedule.

Before you file, it helps to check what the app already shows the user. The **Scheduled** pages in the Claude and Code tabs and the task's own page give the status of the latest run, such as **Waiting for you to sign in** or **Didn't run**.